**Getting Claude's closing answer from an agent run**

After a tool-using agent has finished, a developer usually wants the final text that Claude wrote. With the beta tool runner in the Anthropic Python SDK (`client.beta.messages.tool_runner`), that text sits in the last message yielded by the loop, at the final position of its `content`. The call that displays it is `print(message.content[-1].text)`, placed after the loop. In the November 24, 2025 Claude Cookbook compaction example, this printed the report that `claude-sonnet-4-6` gave after handling all 5 support tickets.

```python
turn_count = 0
for message in runner:
    turn_count += 1

print(message.content[-1].text)
```